A metric that moves between `baseline` and `v1` in a `/claude-api build-eval` report needs an explanation, or the user can't tell what caused the shift in the Claude app's score. The rationale shown in the report's Harness Changes panel comes from a file in each non-baseline variant directory that states what was changed and the reason. That file is `change.md`, and the one-line description of the variant is drawn from its first line that isn't a heading.